Keisha chairs a middle school science department. Her draft plan for a staff AI session is a loose list of tips and tool demos, and she worries that teachers will leave with nothing to hold the ideas together. She wants a short structure that colleagues can remember and name afterward.

AI Fluency for pK-12 Train the Trainer, a Claude Academy course, supplies a workshop kit organized around such a structure: the 4D Framework. Its four parts are Delegation, Description, Discernment, and Diligence. The slide deck, the facilitator guide and the grade-band exercises are all built around these four Ds, so Keisha's teachers work with one shared vocabulary. She can replace her tip list with the kit and run her session on Delegation, Description, Discernment, and Diligence.